While comparing her team's notes with a live agent, Hana sees that the notes spell a tool `Web_Search` and the agent's settings spell it `web_search`. She builds tutoring software on a Managed Agents agent on Amazon Bedrock, and she wonders whether the capital letters matter.

They do. In the Anthropic Terraform provider's `anthropic_beta_bedrock_agent` data source, `tools.agent_toolset_20260401.configs.web_fetch.url_sources.server_tool_results` describes which server tools' results supply URLs that may be fetched. Two of its variants carry a `tools` list: `except` names the tools whose results do not contribute, and `only` names those whose results do. Each entry in either list has one read-only string, `name`, which is the name of the tool.

That `name` is compared exactly, so upper and lower case letters are different. `Web_Search` and `web_search` therefore count as two names, and Hana should match them letter for letter, case included.